`client.beta.sessions.archive` and `client.beta.sessions.delete` are the two beta SDK methods for retiring a Claude Managed Agents session, and each takes the session's ID. The archive method makes the session read-only, and no unarchive operation exists. The delete method removes the session permanently. They are alternatives, shown here side by side:

```
client.beta.sessions.archive(sessionId)  // read-only, no unarchive
client.beta.sessions.delete(sessionId)   // permanent
```